SHA-256 verification separates text that Claude sent to a connector through a file from tool output that merely resembles a `[Text from file ...]` entry in a Compliance API transcript (Claude Enterprise only). Take an untruncated entry, hash the UTF-8 text after its first line, and compare the result with the hash in the `sha256:<hash>:<path>` reference in the `tool_use` `input`. Entries in remote session transcripts are truncated to 10,000 bytes by default, so request more first:

```bash
--data-urlencode "tool_result_max_bytes=-1"
```

Chat messages default to 10,000 characters and use `tool_result_max_chars`.